# How to prepare your answers on input, display and auth

Before recommending a design for your Model Context Protocol (MCP) server, the `build-mcp-server` skill in Anthropic's mcp-server-dev plugin has Claude ask five Phase 1 questions. They cover what the server connects to, who will use it, how many distinct actions it exposes, whether a tool needs mid-call user input or rich display, and what auth the upstream service uses. These steps prepare you for the last two.

1. **Sort each tool by its interaction.** A tool that needs neither input nor rich display can simply return text or JSON.

2. **Mark simple structured input for elicitation.** Entering a value, confirming and picking from a list all qualify. Elicitation needs no UI code and no extra packages: your server sends a flat JSON schema, and the host turns it into a native form.

3. **Plan for hosts without elicitation.** The skill warns that support is new, with Claude Code shipping it in v2.1.76 and Desktop unconfirmed. Because the SDK throws when a client does not advertise the capability, test `clientCapabilities.elicitation` before using it and write a fallback. The pattern is in `references/elicitation.md`.

4. **Mark rich display for MCP app widgets.** Live dashboards, charts and custom pickers with search use these iframe-based widgets, which require `@modelcontextprotocol/ext-apps`.

5. **Identify the upstream auth.** An API key, or no auth at all, is straightforward. OAuth 2.0 means you will need a remote server supporting the CIMD auth flow, which the skill prefers, or DCR. Read `references/auth.md` for that case.